**Q: Is there anyone in the MCP community thinking about science and engineering use cases, or is it all developer tooling?**

Yes, there is a group for that. The Model Context Protocol (MCP) community has a Scientific Computing Interest Group, whose mission is to explore use cases for MCP in scientific and engineering workflows. Its charter gives its group type as Interest Group. The subjects it covers include physical quantities and units, reproducibility of computed results, arrays and large numerical datasets, long-running computation such as simulations, and interoperability with existing scientific standards. It draws its use cases from practitioners in both research and industry, so an academic lab and an engineering company are both the kind of contributor it wants to hear from.